Several employees told Omar, a help desk supervisor, that their roles in Claude for Government changed one morning. He wants only the admin events from that three-hour window, with times written in a UTC offset.

The Claude for Government Compliance API, the read-only audit event feed, filters by time with two optional parameters. `since` (or `created_at.gte`) sets the earliest event time, and `until` (or `created_at.lte`) sets the latest. Each takes an RFC 3339 timestamp or epoch seconds. The exclusive bounds `created_at.gt` and `created_at.lt` are accepted too. Because Omar builds the URL himself, he writes the `+` in each offset as `%2B`:

```http
GET https://<claude-for-government-host>/gateway-api/v1/compliance/activities?since=2026-07-01T09:00:00%2B02:00&until=2026-07-01T12:00:00%2B02:00
x-api-key: <your-compliance-api-key>
```

His window has to fall within the most recent 30 days, which is all that the API serves.